Extended thinking is a special case of thinking in the Claude API that exists for earlier Claude models, such as Claude Haiku 4.5 and Claude Opus 4.5. Each request carries a token budget, `budget_tokens`, and the model reasons against that budget before beginning its answer. The feature is deprecated, and a developer needs it for one purpose only: obtaining thinking from a model that has no adaptive thinking.